Two tool names, `get_estimates_between_two_locations_claude` and `publish_analytics_events`, make up the full tool list of one plugin in the Claude marketplace. That plugin provides fare estimates between any two locations in the United States and shows ride options such as UberX, UberXL, Comfort and Black. It is the Uber plugin for Claude.